**Reference: the tools of the TheySaid plugin for Claude**

TheySaid is a Claude marketplace plugin for AI usability testing. Its listing names 24 tools in alphabetical order. They are easier to remember when sorted into three groups by name.

**Setting up and running tests (seven tools).** Three names concern the test itself: `propose_usability_test`, `launch_usability_test` and `relaunch_usability_test`. Two concern design snapshots: `prepare_design_snapshot` and `check_design_snapshot`. The remaining pair, `get_test_status` and `get_test_results`, refer to a test's status and results.

**Projects and analysis (twelve tools).** Five names refer to projects: `list_projects`, `project_overview`, `project_stats`, `project_estimated_duration` and `cross_project_comparison`. Four refer to breakdowns, questions and responses: `channel_breakdown`, `question_breakdown`, `get_question` and `recent_responses`. The group is completed by `generate_chart`, `flag_result` and `insight_video_metadata`.

**Other tools (five).** These are `company_data`, `contact_list`, `contact_detail`, `org_documents` and `ping`.

Several names line up with the four activities that TheySaid says a user can carry out while staying in the conversation:

| Activity in the chat | Tool whose name corresponds |
|---|---|
| Checking test status | `get_test_status` |
| Exploring results and themes | `get_test_results` |
| Comparing across projects | `cross_project_comparison` |
| Digging into individual responses | `recent_responses` |

The pairings in this table rest on the tool names alone. The activities themselves, from checking status to reading individual responses, are the ones that TheySaid describes for the plugin.